An MCP `session.error` in Claude Managed Agents (beta) informs the developer of a failing Model Context Protocol (MCP) server and leaves the response open. The session can still be used after the event. The developer may block further interaction, trigger a credential rotation, or let the session continue without the affected server's tools. The event's `mcp_server_name` and its error type, `mcp_connection_failed_error` or `mcp_authentication_failed_error`, show which server failed and in what way.